**Q: My desktop automation uses `computer_20251124`. I pointed it at Claude Opus 5.5 on the Claude API and got a 400. Aren't tool versions supposed to carry over to newer models?**

Not always. For computer use, some models accept just one version, and Claude Opus 5.5 (`claude-opus-5-5`) on the Claude API is an example. It takes only the `computer_toolset_20260801` toolset and returns a 400 error for earlier versions such as `computer_20251124` or `computer_20250124`. The fix is to migrate the integration to the toolset, which you declare in `tools` like this:

```json
{"type": "computer_toolset_20260801"}
```

The toolset needs no beta header. Claude's calls arrive as `tool_use` blocks named for a member tool, such as `left_click`, with `"toolset_name": "computer"`, so make sure your handler parses that shape.